`zodOutputFormat()` is the Claude TypeScript SDK helper that validates a structured outputs response, and this separates it from `jsonSchemaOutputFormat()`. Structured outputs make Claude's response follow a JSON schema. On the way out, the two helpers behave alike: by default, each applies the same transformation to the schema. On the way back, `jsonSchemaOutputFormat()` checks nothing. Some constraints, `minimum` among them, are not supported by the API, so a value that violates one goes undetected when the format was built like this:

```typescript
output_config: { format: jsonSchemaOutputFormat(schema) }
```